# Pre-launch test plan: an OAuth-protected remote MCP server for Claude

A server that follows the MCP (Model Context Protocol) authorization specification can still miss the points where Claude's OAuth client is stricter or more specific. Run these four tests before launch.

**Test 1: the sign-in trigger**
- Action: send a request that needs authentication, without a token.
- Pass: the status is `401`, which Claude requires in order to start sign-in.
- Fail: the status is `200` with a `WWW-Authenticate` header. Claude disregards the header on a `200`.

**Test 2: the registration method**
- Action: inspect your authorization server metadata, if you intend Claude to use a Client ID Metadata Document (CIMD).
- Pass: both required CIMD values are advertised.
- Otherwise: Claude normally falls back to Dynamic Client Registration (DCR).

**Test 3: Claude Code's redirect**
- Action: try loopback redirects, which point back to the user's own machine, on several ports and with both host forms.
- Pass: matching is port-agnostic for `127.0.0.1` and equally for `localhost`.
- Fail: any port is accepted for `127.0.0.1` but `localhost` is accepted on a single port only.

**Test 4: latency**
- Action: time each endpoint under realistic load and compare with Claude's limits.

| Request | Time Claude allows |
| - | - |
| Discovery | 10 seconds |
| Registration | 10 seconds |
| Token | 10 seconds |
| Refresh | 30 seconds |